The Delegation-Diligence loop, taught in the Claude Academy course AI Fluency for K-12 Educators, is the outer loop that frames every AI interaction. It has two halves. Before the interaction comes Delegation, where the educator decides what is right to hand off: the right task, the right tool and the right data. After the interaction comes Diligence, where the educator takes responsibility for what comes back by validating it, being transparent about AI's role and standing behind the result.